**Q: Federation is set up in the Claude Console. Can I keep `anthropic_api_key` in the Claude Security workflow as a backup?**

No. A key takes precedence over workload identity federation, so the Claude Security Plugin's GitHub Action must not receive `anthropic_api_key` as well. Remove it, add `id-token: write` to `permissions`, and save the organization, rule, service account and workspace IDs as four repository variables that the step reads:

```yaml
      - id: claude-security
        uses: anthropics/claude-plugins-official/plugins/claude-security
        with:
          anthropic_organization_id: ${{ vars.ANTHROPIC_ORGANIZATION_ID }}
          anthropic_federation_rule_id: ${{ vars.ANTHROPIC_FEDERATION_RULE_ID }}
          anthropic_service_account_id: ${{ vars.ANTHROPIC_SERVICE_ACCOUNT_ID }}
          anthropic_workspace_id: ${{ vars.ANTHROPIC_WORKSPACE_ID }}
```